Copying SPIRE signing keys by hand into an Anthropic federation issuer after every rotation can be replaced with automation, and no discovery endpoint has to be made public. SPIRE Server publishes the keys to external storage on each rotation, and an Admin API update then brings the issuer's inline keys in line, so JWT-SVID identity tokens keep validating for the Claude API. The publishing side is a BundlePublisher plugin, one of `aws_s3`, `gcp_cloudstorage` or `k8s_configmap`, configured with `format = "jwks"`.